Debugging a support bot, Owen wanted to see which tools his company's ticketing server had actually offered during one reply. He had been querying that server separately afterwards and comparing the result with his notes.

The reply can tell him. In a beta Messages API (`POST /v1/messages`) response, an `mcp_tool_listing` content block (`BetaMCPToolListingBlock`) holds the tool listing that the server fetched from an MCP server while producing that response. `mcp_server_name` identifies the MCP server, and each entry in `tools` has a `name`, an `input_schema` and an optional `description`:

```json
{
  "type": "mcp_tool_listing",
  "mcp_server_name": "tickets",
  "tools": [
    {"name": "find_ticket", "input_schema": {"type": "object"}, "description": "Find a ticket"}
  ]
}
```

Owen can log this block, allowing for entries without a `description`. It should stay in the assistant message when he sends the conversation back.